An incorrect server clock can make a brand-new Zoom OAuth token appear to have already run out. Syncing server time resolves it, and the token lifecycle guide in the partner-built Zoom plugin's OAuth skill gives `sudo ntpdate -s time.nist.gov` as a command for doing so. The symptom that the guide ties to this cause is seeing "Token expired" right after getting the token.